**Why one MCP endpoint should serve both old and new versions to Claude**

Not every Claude connection asks a Model Context Protocol (MCP) server which versions it supports. Some begin with the older `initialize` handshake, so a server that drops older versions leaves those connections unanswered. Dependable forms and links, the two kinds of elicitation request that ask the person for input during a tool call, can't be assumed in Claude on specification version 2025-11-25 or anything before it. A server that needs elicitation therefore keeps older versions available at the same endpoint while targeting specification version 2026-07-28.